# Decision guide: why is Claude not calling my MCP tool?

An agent built on the Claude Agent SDK can leave an MCP (Model Context Protocol) tool unused for two different reasons. The deciding question is whether Claude can see the tool.

## Claude sees the tool but never calls it

Check permissions first. The `allowedTools` option pre-approves MCP tools, and `disallowedTools` denies them. A wildcard entry auto-approves calls to the tools of one server:

```typescript
options: {
  mcpServers: {
    // your servers
  },
  allowedTools: ["mcp__servername__*"]
}
```

Replace `servername` with the name you gave the server. In Python, the equivalent is `allowed_tools=["mcp__servername__*"]` in `ClaudeAgentOptions`.

## One tool is absent from an SDK MCP server (TypeScript)

An SDK MCP server is one created with `createSdkMcpServer()`, which runs inside your application. If the input schema of one of its tools cannot be converted to JSON Schema, the server omits that tool when it lists its tools, and the SDK emits a warning at that moment. Under Node.js, look for a process warning with the code `CLAUDE_SDK_MCP_TOOL_SCHEMA_UNCONVERTIBLE`. The input schema is what needs fixing in this case.

## Every tool from an SDK MCP server is absent, with no warning

Check the installed version of the TypeScript Agent SDK. Before v0.3.286, a single unconvertible schema made the server's entire tool listing fail. No such warning appeared, and none of that server's tools reached Claude. On those versions, one bad schema is a plausible explanation for a server that seems to offer nothing.